# Questions and answers: environments and self-hosted runners for Claude Tag

*What is an environment, and who sets one up?*
In Claude Tag (Claude in Slack), it is an organization-shared cloud environment that supplies channel sessions with a setup script, environment variables and a network access level. An Owner adds it and fills in those three parts on the **Cloud environments** page of admin settings.

*Where is it assigned?*
The Owner goes to **Claude's access > Channels** and opens the page of the channel or workspace, or **Slack** to cover the organization. The **Environment** picker is on the **Advanced** tab, under **Sessions**.

*We plan to pick a self-hosted environment. Can several sessions share a container?*
They shouldn't. Each session should have a container to itself. Every runner process belongs in a fresh container or VM that is destroyed as soon as the process exits.

*Which runner options apply?*
Use `--capacity 1`, and leave `--drain-grace-sec` at its default of `0`.

*Can we keep the disk when a runner restarts?*
No. A filesystem should not be reused between runner restarts.

*What goes wrong if containers are shared?*
Transcripts of earlier sessions and Claude Tag memory stay behind, including what Claude remembered from private channels and group DMs. Whichever session runs next on that container or disk is able to read and change them. This is why Anthropic strongly recommends a fresh container or VM for each session.